**I reopened an old teammate session myself with `claude --resume`, and now it hits `Only a teammate can approve a shutdown request`. How do I close it?**

Run `/exit` at that session's prompt. Claude Code gives this refusal when a session that isn't running as an agent team teammate sends a shutdown approval, and a former teammate that you resumed yourself with `claude --resume` can receive it. The refusal means nothing was sent and nothing shut down, so the session is still open until you end it.

The advice differs when the same refusal shows up in a lead session. There, you check whether the teammate has since shut down and, if it hasn't, ask the lead to shut it down.